**`http_client` as the override for keep-alive (Anthropic Python SDK)**

`http_client` is a client option in the Anthropic Python SDK, and passing a custom one overrides the SDK's TCP socket keep-alive setting. The SDK sets that keep-alive option itself, with the aim of reducing the impact of idle connection timeouts on some networks during Claude API requests. Leaving `http_client` unset keeps the SDK's keep-alive setting in place.